**Salesforce org preparation when leaving the Claude Desktop beta setup**

Org preparation is the first step of moving Claude Desktop off Salesforce's beta server (URL ending in `headless-360`), and it must be completed in full. A Salesforce admin registers Claude Desktop in Salesforce's Headless Toolkit App as an agent that runs on each user's local machine, not on a provider's server, with **Redirect URL** `http://localhost:53280/callback`. The admin then copies the agent's Consumer Key, which is new, and activates the **Salesforce** MCP server. A production org needs usage-based billing first; a sandbox org does not.